`create-cowork-plugin` is one of the two skills included in the Plugin Management plugin on the Claude marketplace. It guides users through creating a new plugin from scratch in a cowork session. Its description says to use it when users want to create, build, make, develop or scaffold a plugin.